It is the night before a board meeting, and a chief of staff is rereading a presentation for the fourth time because the figures changed again. Alice Fong of Anthropic's corporate finance and strategy team describes the same problem with Anthropic's quarterly board deck. The numbers are refreshed up to the morning it goes out, and partners update their own slides at the same time. Each change means checking again whether the commentary on one slide still reconciles with a figure on another, and whether someone introduced a metric without defining it. In her May 2026 article she says Claude now does this checking: "it holds the integrity layer underneath the work, so my time goes to the narrative on top."